A morning review of an overnight agent can begin with the full trigger history. In the Python SDK for Claude Managed Agents (beta), this loop prints one line per deployment run (one trigger attempt of the scheduled deployment `deployment`), showing the session ID or, on failure, the error type:

```python
for run in client.beta.deployment_runs.list(
    deployment_id=deployment.id,
):
    print(run.created_at, run.session_id or run.error.type)
```

If only failures matter, print `run.created_at`, `run.error.type` and `run.error.message`, and add one argument to the same call: `has_error=True`.